Each change block in the `PLAN.md` template of Anthropic's single-agent-loop-kit, which tracks a move from a multi-agent system toward one agent loop, ends with two lines:

```markdown
- Decision (who, when): keep / fix / revert
- Left open after the decision:
```

The first line picks one of three outcomes for the change and notes who decided and when. The second holds whatever remained unresolved once that decision was made.